**Workspace membership under `workspace_ids` and `applies_to_all_workspaces`**

`workspace_ids` and `applies_to_all_workspaces` are two ways to enable an Anthropic federation rule, the authorization rule that binds an external OIDC identity to Anthropic and mints workspace-scoped tokens. With either one, the rule's target service account must be a member of the workspace that the token is scoped to. Membership of the default workspace is implicit. Rules that carry only the legacy `workspace_id` binding do not enforce this requirement. Both attributes are read-only on the `anthropic_federation_rule` Terraform data source.